**Q: I administer Claude Desktop for a third-party deployment. What switches do I have over what live artifacts can do, and over design systems?**

Claude Desktop v19.9903.0 (2026-12-10) added three settings for third-party (3P) deployments, and each one restricts something when you set it to `false`:

- `artifactsClaudeEnabled`: `false` stops live artifacts from asking Claude.
- `artifactsConnectorsEnabled`: `false` stops live artifacts from calling people's connectors.
- `artifactsDesignSystemsEnabled` (beta): `false` means that people can't add or pick a design system for Design and Slides.

For example, to cut live artifacts off from connectors, the key to change is `artifactsConnectorsEnabled`. Only the design-system setting carried the beta label in that release.